**Q: I administer our Claude Enterprise account, and I'm new to Claude Security. I'd like some engineers to look at projects without everyone being able to set up new ones or sort through the results. Is there any way to divide that up?**

Yes. The beta version of Claude Security that Anthropic announced on October 21, 2026 added role-based access controls, which let admins decide who is allowed to do what. Anthropic named three things that admins choose: who may create projects, who may view those projects, and who may triage findings, meaning review and sort the issues that scans report. For your case, you would decide as admin which people may view projects, which may create them, and which may triage findings.